**Q: Two things I'd love to do in Claude Code: stop people from running `/deploy` until it's been signed off, and make our review skill always use the team checklist. Are hooks any good for that?**

Both fit the `UserPromptExpansion` hook event, which runs when a command the user typed expands into a prompt, before Claude sees it.

For the first, give a hook the matcher `deploy` and have it check for an approval file. If the file is missing, the hook returns `decision: "block"` and `/deploy` doesn't expand.

For the second, match the review skill's name and return the team's review checklist as `additionalContext`, a string that Claude Code adds to Claude's context alongside the expanded prompt.